**Q: I committed a `modelPicker` block to our repo's `.claude/settings.json`, but `/model` looks unchanged for everyone. What did I get wrong?**

The file is the problem. Claude Code reads `modelPicker`, the setting that lists the models in the `/model` picker, from only three sources: managed settings, `--settings` and user settings (`~/.claude/settings.json`). It ignores the key in project settings and in local settings (`.claude/settings.local.json`), so that a repository someone clones can't relabel their picker.

Move the block to one of those three sources, and check that people run v2.1.242 or later. The highest of the three that sets the key supplies the whole lineup. Claude Code never combines lineups from two sources, so rows in a lower source are not added to the winning list.